A legislative analyst preparing a hearing brief is asked what agencies have gained overall from a child welfare software company that lawmakers keep mentioning. The company is Binti, and Anthropic's case study on it lists four overall results for agencies.

Binti helped child welfare agencies reduce the time spent on administrative work by 20-40%. It helped them increase the number of foster and adoptive families approved annually by about 30%, and reduce the number of days to approve those families by about 18%. It also helped agencies approve over 100,000 foster and adoptive families in total.

The analyst should present these as Binti's general impact, attributed to Anthropic's case study. That document lists them first and then says that with Claude, Binti is now able to drive even greater impact for agencies.